A debate coach runs practice rounds over video and asks her developer for a way to know who is talking at any moment. The developer also wants a log line whenever the sound setup changes.

Both needs map to events that the Zoom plugin's Session Join Pattern example listens to in the web Zoom Video SDK. The Zoom plugin is a partner-built Claude plugin in Anthropic's knowledge-work-plugins repository. The `active-speaker` event has an array as its payload; the example first confirms that the array is not empty and then reads `payload[0].userId`. The `current-audio-change` event has a payload with `action` and `type` fields, which the example logs.

```javascript
client.on('current-audio-change', (payload) => {
  console.log('Audio change:', payload.action, payload.type);
});

client.on('active-speaker', (payload) => {
  if (payload.length > 0) {
    console.log('Active speaker:', payload[0].userId);
  }
});
```